**Q: I installed the Anthropic Python SDK expecting OpenTelemetry spans, but none are appearing. Is there a precondition I missed?**

Check whether your application has registered an OpenTelemetry tracer provider. The Anthropic Python SDK emits spans when a provider is registered, so that registration is the condition to verify first, and it is your application's job. A span is OpenTelemetry's record of a single operation. With a provider in place, the SDK produces one span for each request that it sends. From there, the spans can be sent on to your observability platform, where you can view your Claude API requests.